"Validation stops" is how the plugin pre-submission checklist for the Claude plugin directory marks checks that end validation before there is a report. These checks concern problems with the repository. When one occurs after you select **Validate** in the developer portal, the submission form shows a single error, such as **Couldn't validate that repository**, and lists no findings.